Fatima, a cloud administrator, received a ticket asking her to provision an S3 bucket so that a developer's agent on Amazon Bedrock could keep memories. She is checking whether that bucket is really needed.

With a memory store in the Managed Agents beta of the Claude API on Amazon Bedrock, it isn't. A memory store is a named container for agent memories, and its `backend` says where those memories are kept. The only backend type listed is `{"type": "managed"}`, under which the service manages the memories itself. The caller supplies no S3 bucket, and nothing is mounted in the sandbox. This backend also applies when `backend` is omitted or null in `POST /anthropic/v1/memory_stores`. Fatima can close the bucket ticket and tell the developer not to look for a mounted directory in the sandbox.